**List RBAC Role Permissions: curl example**

List RBAC Role Permissions, a Claude API endpoint in the RBAC (role-based access control) Roles API for Claude Enterprise organizations only, can be called with a single curl command:

```bash
curl https://api.anthropic.com/v1/organizations/rbac_roles/$RBAC_ROLE_ID/permissions \
    -H 'anthropic-version: 2026-10-21' \
    -H "Authorization: Bearer $ANTHROPIC_API_KEY"
```

The command reads two shell variables: `$RBAC_ROLE_ID` supplies the role's ID in the path, and `$ANTHROPIC_API_KEY` supplies the key. It sends two headers and returns the permissions that the role grants.